Two developers at a small analytics company fixed the same broken export last week without knowing it. Their manager, Fatima, wants people to call dibs on a job before starting, and she wants one place that shows what is still pending.

KoalaFix, a shared-memory connector in the Claude marketplace for teams using several AI tools, handles this with two tools. The `work` tool tracks work: a user can claim a task, see overlapping work, finish the task or hand it to a teammate. A developer who claims the export fix can therefore see whether someone else's work overlaps with it. The `open` tool lists open items, meaning what is waiting on the user or on the team. For each one it shows who owns it and how it closes, which gives Fatima the pending list she asked for.